`RoleLevel` is a boolean field of the Amazon Redshift Data API's `ListStatements` request, and it controls whose statements appear in the list. The redshift-api skill reference in Anthropic's claude-tag-plugins repository gives its default as `true`, which returns statements run by any session assuming the same IAM role. A value of `false` restricts the results to the current IAM session.

```json
{"StatementName": "prefix", "Status": "FINISHED", "RoleLevel": true}
```